# Design Note: An Automated Publisher for Organization Plugins

This note describes a job that publishes new versions of Plugins owned by a Claude Enterprise organization, using Claude's Plugins API.

**Endpoint.** Each publish is one call to Create Plugin Version, `POST /v1/organizations/plugins/{plugin_id}/versions`, which adds a version from uploaded files. The job's configuration stores each Plugin's ID, a string beginning with `plugin_`.

**Packaging.** The API offers two ways to send files. One is a separate `files[]` part per file, where the part's filename gives the file's path within the Plugin:

```bash
-F 'files[]=@SKILL.md;filename=skills/review-pr/SKILL.md'
```

The other is one `.zip` or `.plugin` archive containing everything. The job uses the archive, so its request has a single file part however many skills a Plugin gains.

**Pacing.** The organization gets 60 requests per minute, shared among all Plugins API requests that create, change, or delete something. Because other tools spend from that same allowance, the job queues its uploads and stays under the limit.

**Error handling.** The job branches on `error.details.error_code`, since a status alone can be ambiguous: `cmek_key_disabled`, `cmek_key_network_blocked`, and `unsupported_charset` all arrive as HTTP 400. It also recognizes `sandbox_egress_restricted` (403), `skill_name_taken` (409), and `registration_pending` (503), and it has a fallback for general HTTP errors.

**The pending state.** `registration_pending` is recorded as "stored, not yet usable" and not as a lost upload. A later version create on that Plugin completes the pending version, so the job marks the Plugin for a follow-up call.